**Snippet with commentary: a Python preflight check for linked billing requests**

Linked billing, part of Claude Platform OAuth, is in beta on the Claude API. This application-side Python helper answers two questions before a request goes out: whether linked billing supports the model, and whether the beta header is needed.

```python
LINKED_BILLING_MODELS = {
    "claude-haiku-4-5-20251001", "claude-haiku-5-5",
    "claude-sonnet-4-6", "claude-sonnet-5", "claude-sonnet-5-5",
    "claude-sonnet-5-6",
    "claude-opus-4-5-20251101", "claude-opus-4-6", "claude-opus-4-7",
    "claude-opus-4-8", "claude-opus-5", "claude-opus-5-5",
    "claude-opus-5-6",
    "claude-mythos-preview", "claude-mythos-5", "claude-mythos-5-1",
    "claude-mythos-5-2",
    "claude-fable-5", "claude-fable-5-1", "claude-fable-5-2",
}

def preflight(model: str, sends_billing_policy: bool) -> list[str]:
    if model not in LINKED_BILLING_MODELS:
        raise ValueError(f"{model} is not supported for linked billing")
    if sends_billing_policy:
        return ["user-profiles-billing-2026-10-01"]
    return []
```

The set holds all twenty supported models, so a model name outside it fails locally with a clear message.

The return value reflects a narrow rule. A request that sends `billing_policy` needs the beta header `user-profiles-billing-2026-10-01`. A request without `billing_policy` can leave the header off, which is why the function returns an empty list for it.

This check concerns only calls to the Claude API, the service that returns errors while a customer is being billed. It does nothing for the other source of linked billing errors, `auth.claude.com`, which reports failures while a customer is being linked. Those reach the app on its redirect URI or from the code exchange and need separate handling. Whichever way one arrives, the app should treat the attempt as having made no connection, the record that ties the customer's Claude organization to one of the app's user profiles.